**If I edit a running session's tools, am I also rewriting the site lists that each subagent brought with it?**

You are not. In a Claude Managed Agents multiagent session (beta, header `managed-agents-2026-04-01`), an agent listed in the `predefined_agents` list of `subagents` keeps its own `allowed_domains` and `blocked_domains` exactly as its agent definition set them when the session was created. Updating the session's tools leaves those lists alone.

The update still reaches that agent's thread from its next turn, because the current lists of the session's agent are enforced alongside its own. Suppose the listed agent allows only `example.com` and you add `example.org` to the session's `allowed_domains`. The listed agent still cannot reach `example.org`, since its own list does not cover it.